Deep investigations in a log-analysis tool run on Claude Mythos 5.2, and the team wants Claude Fable 5.1 to write the closing report from the same conversation. They expect the sibling model to pick up where the investigation ended.

It receives the visible messages but not the Claude Mythos 5.2 reasoning. Preserved thinking replays `thinking` blocks only to models that read them, and no model released earlier than Claude Fable 5.2 and Claude Mythos 5.2 reads theirs. Every move from those two to an earlier model is a downgrade, whether the target is Claude Fable 5.1, Claude Opus 5.5 or a refusal-fallback model.

The API drops the blocks with reason `model_binding_mismatch` and returns 200 whether `prefix_mismatch_behavior` is `"error"` or `"drop_block"`. To keep the reasoning, the report can stay on Claude Mythos 5.2 or go to Claude Fable 5.2.